**Tags, wallets and ignore rules in Tres Finance ERP rules**

Many ERP rules on the Tres Finance platform match transactions by tag. The tres-erp-rule-suggestions skill, which ships in the TRES Finance plugin, draws tags from two places: classification activities, which are system-assigned values such as INTERNAL TRANSFER or STAKING REWARDS, and custom activity labels. According to the skill, the rule engine treats the two as interchangeable. It therefore tells Claude to merge them into a single "TAGS" list and never to present them as separate categories.

Rules are drafted in a rules.json file. This one excludes spam from the journal:

```json
{
  "name": "Spam",
  "conditions": {
    "tags": ["SPAM"]
  },
  "accounts": {},
  "is_ignore": true
}
```

To apply the rule, the skill maps it to the `upsertRule` input. Three translations are involved:

1. The rule has no `is_default` key. An absent or false `is_default` yields `type: "CUSTOM_RULE"`, whereas `is_default: true` yields `type: "DEFAULT"`.
2. `conditions.tags` moves to `filters.tags`, and each plain string becomes an object in the format `[{"id": "TAG", "name": "TAG"}]`. Here the result is `[{"id": "SPAM", "name": "SPAM"}]`.
3. `is_ignore: true` is renamed to `isIgnore: true`.

Wallet conditions are handled differently from tags. A tag only needs reformatting, but `conditions.wallets` becomes `filters.wallets` and must be enriched with `id`, `address` and `parentPlatform`, which come from `erp.wallets`.